**Standard resolution tier and PDF page images**

The Standard resolution tier sets the limits that the Claude API applies to PDF page images. Each page is converted into an image and fitted within that tier, which caps it at 1,568 visual tokens, the tokens that an image consumes. The cap is identical on every Claude model. It covers the image only; the page's extracted text is counted separately as text tokens.